A student who sees the same tag on every question in a subject stops reading it, and the state-law differences that matter get buried. For that reason a divergence tag belongs inside the question, scoped to one rule, as in `[CA does not diverge on UCC § 2-207 — this answer holds on the CA bar.]`. No tag is needed where the California framing is already explicit, for instance a Community Property question on a state-specific essay day. Claude receives these instructions from the `bar-prep-questions` skill in the Law Student plugin of Anthropic's claude-for-legal repository.